Nadia manages the Claude Enterprise account for a retail chain, which has configured how long its Claude data is kept. Several store planners have just been removed from the organization, and she wants to know whether those rules still reach their data or stopped applying when they left.

The feature involved is custom data retention. In Claude Enterprise organizations specifically, a removed user's data remains subject to whatever custom data retention settings are configured, so the planners' data continues under the chain's rules. There is one exception Nadia should note: custom data retention doesn't cover the memory of members who have left the organization. If the chain wants a planner's account and data permanently deleted, an Owner or Primary Owner can ask Anthropic Support.